A wrong fact written into the CLAUDE.md configuration file would carry into every future output, so it is worth catching at setup. Where a check is possible, Claude tests user-stated deadlines, thresholds, case names, statute numbers, rule citations, jurisdictions and registration numbers first, and surfaces disagreements like this:

```
You said the threshold is X; my understanding is Y — can you confirm which goes in the profile? [premise flagged — verify]
```

The instruction and its reasoning come from the `legal-builder-hub` cold-start-interview skill in anthropics/claude-for-legal.